**Q: I've been through the admin options, and my read is that Anthropic-hosted Claude Code cloud environments have no single network allowlist for the whole organization. Is that right?**

Yes. Anthropic's enterprise guide to securing coding agents (November 23, 2026) states that Anthropic-hosted environments have no organization-wide allowlist. Owners can set network access on each shared environment, but that is a per-environment setting.

An organization that needs to lock where cloud sessions can connect, so that developers can't change it, uses self-hosted environments. These were in public beta as of the guide's date. In a self-hosted environment, the organization's own network boundary is what limits the connections a session can make.